**Troubleshooting `org:admin` tokens from the `ant` CLI (Claude Console organizations)**

These entries assume a sign-in with `ant auth login --profile admin --admin`, which requests the `org:admin` scope for managing an organization, and a token exported in `ANTHROPIC_AUTH_TOKEN`.

**Sign-in fails with `This organization doesn't allow signing in without an API key`.**
Repeat the sign-in commands, replacing `--admin` with `--scope "org:admin"`:

```bash
ant auth login --profile admin --scope "org:admin"
export ANTHROPIC_AUTH_TOKEN=$(ant auth print-credentials \
  --profile admin --access-token)
```

A token obtained this way manages the organization, but it is unable to call Claude.

**Calls worked earlier and now return 401.**
The exported token has a short life, and no process refreshes the variable. Run the `export` command shown above again; it fetches a new token when the old one has expired. Should 401 responses continue, log in once more with exactly the `ant auth login` command you used originally, then repeat the `export`.

**The token is exported, yet the SDK or CLI does not use it.**
Check for `ANTHROPIC_API_KEY`. As long as that variable has a value, both the SDK and `ant` authenticate with the key. Run `unset ANTHROPIC_API_KEY`. From then on, calls in that shell send the exported token regardless of the active profile.

**On Windows, code cannot find the sign-in.**
The CLI can be installed in Windows Subsystem for Linux (WSL) with `curl -fsSL https://platform.claude.com/install/ant.sh | sh`. If you signed in inside WSL, run your code inside WSL too.

**`ant` is not found after `go install`.**
Installing with `go install github.com/anthropics/anthropic-cli/v2/cmd/ant@latest` needs Go 1.26.11 or later and leaves the binary in `$(go env GOPATH)/bin`. Add that directory to the path:

```bash
export PATH="$PATH:$(go env GOPATH)/bin"
```